Session tokens are what Zoom Video SDK sessions use, and such a session is a different thing from a Zoom Meeting. That point is stated among the core notes of zoom-video-sdk-react-native, the skill for custom React Native video experiences in the partner-built Zoom plugin, which is published in the anthropics/knowledge-work-plugins repository on GitHub.